TheySaid is a plugin listed in the Claude marketplace. Its job is usability testing: it runs AI-powered tests on any live app, prototype or design and returns what its listing calls "actionable insights". All of this happens from the chat, so the person who asks for a test also receives the insights in the Claude conversation.